Picking a Claude Opus 4.x model by thinking mechanism narrows the list quickly. Code that sends a token budget (`type: enabled` with `budget_tokens`, the legacy manual extended thinking) works with Claude Opus 4.6 (`claude-opus-4-6`) and Claude Opus 4.5 (`claude-opus-4-5-20251101`), though the latter is deprecated on Anthropic-operated platforms. Code that sends `type: adaptive`, letting the model choose its depth, works with Claude Opus 4.6, Claude Opus 4.7 (`claude-opus-4-7`) and Claude Opus 4.8 (`claude-opus-4-8`). Claude Opus 4.6 alone takes both. None of the four thinks unless the Messages API request includes the `thinking` parameter.